First time setting up Claude API access with a key? Confirm that your role permits creating one, since that is required. Next, visit platform.claude.com, the Claude Console, and either sign in or register an account. From there, go to `platform.claude.com/keys/api-keys` and press **Create key**. What you are making with that button is a Developer API key, the secret your code uses when it calls Claude.